**Q: I've got the Remote.com plugin in Claude Code and I'm about to set up API access. I assumed its auth skill only deals with OAuth. Is that right?**

No, it covers two kinds of authentication. The skill, named remote-api-auth, handles authenticating to the Remote.com REST API and obtaining access tokens for an integration. Its description distinguishes customer auth, which uses an API token, from partner auth, which uses OAuth, and choosing between those two is one of the situations the skill is meant for. Setting up API access, as you are doing now, is another stated use, so remote-api-auth is the relevant skill in the Remote.com plugin whichever route your integration takes.